Shipping methods, store order JSON, logs and timelines are the subjects named in the tools Claude has for orders on a ShipBob account. Logs and timelines each appear twice, once with the ending `-by-orderid-shipmentid` and once with `-by-shipmentid`:

```
orders-get-shipping-method
orders-get-store-order-json-by-orderid
orders-get-logs-by-orderid-shipmentid
orders-get-logs-by-shipmentid
orders-get-timeline-by-orderid-shipmentid
orders-get-timeline-by-shipmentid
```

These six tools form the order group of the ShipBob connector, listed in the Claude marketplace.